# What Claude Code handles with no setup

Claude Code is designed so that, in most cases, the first plain prompt typed into a fresh session produces the right result without any configuration. Three defaults show how this works.

**Auto mode.** New sessions in the terminal and in VS Code start in auto mode, a mode in which commands run without the user approving each one. Auto mode still has limits: it blocks dramatic actions, such as deploying to production or force pushing over someone else's work.

**Subagents.** When parts of a task are independent of each other, Claude can delegate them to subagents. The delegated work proceeds in parallel, and the main conversation stays focused.

**Automatic compaction.** The context window can hold only so much of a conversation. Claude Code compacts the conversation on its own before that window fills, so a long session continues without the user managing it.

These defaults stop being enough when a project has knowledge, rules or constraints that Claude cannot see from the code alone. Typical cases include:

- a deploy process that exists only in someone's head
- a file that must never be read
- a check that has to pass before any work counts as done
- a budget that the work has to stay under

No default can know these things about a particular project, so they are where a small amount of setup pays off. A developer starting with Claude Code in a new repository can therefore begin by typing the task, and add configuration once one of these project-specific needs appears.